**Where do the tool and parameter descriptions go when my Claude tool is a Java class?**

*I'm moving a weather lookup to the Anthropic Java SDK and can't find a description setter.*

They go in two Jackson annotations from `com.fasterxml.jackson.annotation`. Put `@JsonClassDescription` on the class to say what the tool does, and put `@JsonPropertyDescription` on each public field to explain that parameter. Fields aren't limited to strings: an enum type such as `Unit` works too.

```java
enum Unit { CELSIUS, FAHRENHEIT }

@JsonClassDescription("Get the weather in a given location")
static class GetWeather {

    @JsonPropertyDescription("The city and state, e.g. San Francisco, CA")
    public String location;

    @JsonPropertyDescription("The unit of temperature")
    public Unit unit;
}
```

Declare the class as top-level or as a `static` nested class, because Jackson Databind cannot instantiate non-static inner classes. You then register it through `addTool()` on the beta `MessageCreateParams` builder.